Klue is a plugin that appears in the Claude marketplace on claude.com, at the address claude.com/marketplace/plugins/klue. Its maker is the company of the same name, Klue, and the listing credits it as "Made by Klue". The plugin also carries the label "Anthropic verified" on its marketplace page.